Nobody knows in advance who in an organization will produce the innovation. That is the reason behind a usual piece of advice for engineering leaders who are choosing between a pilot for part of the organization and tokens for everyone to experiment with: hand the tokens to everyone. The advice comes from Boris Cherny, who created Claude Code at Anthropic and who described it during his Office Hours conversation with Andy Fang of DoorDash.